**Decision guide: choosing a workspace from the Claude API PHP SDK**

An API key that isn't scoped to one workspace leaves the application to name the workspace itself. The PHP SDK offers two working ways to do so, and one tempting way that should be avoided.

**Per call.** Pass `workspaceID:` on each `create()` call. This suits code in which the workspace varies from one request to the next.

**For the whole client.** Set the `anthropic-workspace-id` header in a middleware, a function that receives the outgoing request, may alter it, and passes it along. This suits an application that mostly works in one workspace. The header set this way also reaches the tool runner and the Managed Agents methods.

```php
use Anthropic\Client;
use Psr\Http\Message\RequestInterface;
use Psr\Http\Message\ResponseInterface;

$workspaceMiddleware = function (RequestInterface $request, callable $next): ResponseInterface {
    if (!$request->hasHeader('anthropic-workspace-id')) {
        $request = $request->withHeader('anthropic-workspace-id', 'wrkspc_...');
    }

    return $next($request);
};

$client = new Client(requestOptions: ['middleware' => [$workspaceMiddleware]]);
```

**Both together.** The two approaches combine. The middleware above fills in the header only when the request lacks it, and a `workspaceID:` given on an individual call takes precedence. The middleware serves as the default and the argument as the exception.

**Not through `extraHeaders`.** Putting the workspace header in the client's `extraHeaders` looks simpler, but the tool runner and the Managed Agents methods supply `extraHeaders` of their own, and theirs replace the client's. A workspace header placed there would be lost on those calls.